**`# noqa`, `# pyright: ignore` and `# type: ignore` in anthropic-sdk-python**

These three comments silence a checker, and the CLAUDE.md of the Anthropic Python SDK says to use them rarely. In its words, in this SDK one of them "usually means the code is doing something wrong." Contributors are told to fix the code or its types first. Suppression is reserved for the case where the checker is the one that is wrong, and then it follows the file's rules under Typing.